**Can environment variables alone connect an internal MCP server? A conversation**

*Priya is adding an internal MCP server to a self-hosted Claude Managed Agents deployment. Tom has run the deployment for a while.*

**Priya:** I was hoping to do this entirely with `CMA_` variables.

**Tom:** You can't. Settings belong in the YAML file as a rule, and two of the ones you need exist only there. What have you got so far?

**Priya:** Nothing connects at all.

**Tom:** That's expected while `mcp.allowed_hostnames` is unset, because the server then connects to no MCP server. Add the exact hostname. Its variable is `CMA_MCP__ALLOWED_HOSTNAMES`. A host by itself allows every port, or you can write one `host:port` entry per port. Pick one style for each host, since mixing them prevents startup.

**Priya:** Our host resolves to a private address.

**Tom:** Then it also goes in `mcp.private_hostnames`, which picks out the allowed hosts that can resolve privately. That one is file only, with no default.

**Priya:** The MCP server should get an agent token too.

**Tom:** List the receiver in `agent_identity.direct.audiences`, the second file-only setting. An entry pairs an `audience` URL with `urls`, the URL prefixes of the receiver's MCP servers. Adding it turns agent identity on, as any `agent_identity.*` setting does. You then owe the server `agent_identity.issuer`, the `https://` URL for the tokens' `iss` claim, plus exactly one of `key_file`, `key_secret` or `kms_key`.

**Priya:** One tool returns large results.

**Tom:** A session keeps up to `mcp.max_result_bytes` of each result, and the server discards the remainder. The default is `8388608`, the minimum is `1024`, and the variable is `CMA_MCP__MAX_RESULT_BYTES`. Raising it won't get a response over 8 MiB through, because the server refuses those.